The verification step of the Zoom plugin's PulseAudio guide (anthropics/knowledge-work-plugins repository) checks three things in a Zoom Video SDK for Linux setup. It confirms that PulseAudio is running, lists the audio devices with `pactl`, and prints the configuration file `~/.config/zoomus.conf`:

```bash
pulseaudio --check && echo "Running" || echo "Not running"

pactl list sinks short
pactl list sources short

cat ~/.config/zoomus.conf
```